**Why nothing is switched on after an import**

A user who moves to a new device and finds every plugin, skill, and scheduled task switched off is seeing the normal result of importing an export file in Claude Desktop on third-party (3P). Their earlier on state does not carry over. To learn which ones had been active, the user reads the names on the import's final screen. A scheduled task that is enabled on the new device while it is still enabled on the old one runs in both places, so the old copy should be turned off first.